**Q: In Launch Radar, what access do the classifier and the orchestrator each get?**

They share the middle tier of Launch Radar's three-tier isolation in anthropics/claude-for-legal, and that tier's tools are `Read`, `Grep`, `Glob` and `Agent`. The `risk-classifier` worker has no MCP and no network. It works from two inputs: the validated launch list returned by `tracker-reader`, the worker that reads tickets, and the user's risk calibration file. The orchestrator is the only member of the tier with connectors, and those are read-only connectors for Linear, Jira, Asana and Drive. It holds no Write tool, and it never parses raw ticket bodies itself.